**Q: What should a brand decide about how it talks about rivals and its own market category, according to the brand-review skill in Anthropic's marketing plugin?**

A: Four decisions appear under competitor and category terms in the brand-review skill, which belongs to the marketing plugin in Anthropic's knowledge-work-plugins repository. One is how to refer to the product category, where the skill says to use the brand's preferred framing. Another is how to refer to competitors, either by name or generically. A third is which terms coined by competitors should be avoided. The fourth is the brand's preferred differentiation language. The skill presents by-name and generic references as the two options and does not pick one for every brand.